**I'm adding a config table for our `wag` credentials. How wide should the columns be for the URL, scope and tenant?**

Size them to the API's own maximums. A `wag` credential is the vault credential for workload authorization grants, the beta, by-request feature of Claude Managed Agents that lets an agent call an MCP server under its own identity. Three fields in its `auth` object are capped:

| Field | Maximum |
| --- | --- |
| `mcp_server_url` | 2,047 characters |
| `scope` | 512 characters and 16 values |
| `aud_tenant` | 256 characters |

`scope` has two limits, and a column width enforces only one of them. The value is a space-separated list of OAuth scopes, so check the count of 16 in code. Both `scope` and `aud_tenant` are optional, so let those columns be empty.